**Why you see only totals for some pull requests**

A `REVIEW.md` rule written for particular missed bugs may or may not help with other bugs. To let you find out, a Claude Code code review eval keeps roughly one third of its test set as a final check, and for those pull requests it displays nothing beyond total scores. This begins when the set contains 20 bug-introducing pull requests. The behavior belongs to `/eval-builder`, the command in public beta that runs `/code-review` on old pull requests from your Git history.